A CI job at a mapping startup picks up a refactoring conversation that a partner company began with the Claude Agent SDK. The job authenticates as the startup and gets a 403 error, which can happen on any model when a conversation comes from another organization.

The job needs a credential from the partner's organization. First unset any key or token from a different organization, since it can override other credentials. Then choose by where the code runs, in the Agent SDK or Claude Code alike:

- **CI job, server, or other workload:** use the partner organization's Workload Identity Federation settings.
- **Your own machine:** sign in to that organization.
- **No sign-in or federation settings for it:** use one of its Developer API keys.

For this job, federation is the fit. Without any access to the partner's organization, start a new conversation.